Archive a Credential, a beta endpoint of the Claude API, can be called from a shell with curl against `api.anthropic.com`. The command below archives the credential `$CREDENTIAL_ID` in the vault `$VAULT_ID`. It uses the `POST` method, declares an empty body, sets the version and beta headers, and passes the API key as a bearer token.

```bash
curl https://api.anthropic.com/v1/vaults/$VAULT_ID/credentials/$CREDENTIAL_ID/archive \
    -X POST \
    -H 'Content-Length: 0' \
    -H 'anthropic-version: 2026-10-21' \
    -H 'anthropic-beta: managed-agents-2026-04-01' \
    -H "Authorization: Bearer $ANTHROPIC_API_KEY"
```